**Letting the agent fetch pages that search finds**

Finding a page through search and fetching it are controlled separately in Claude Desktop on third-party (3P). The egress allowlist places no limit on searches, whether they are provider-run or come from the built-in `websearch` server. Retrieving the contents of a result is a job for the Web Fetch tool, and an administrator enables it in one of two ways. One is opening public pages to Web Fetch. The other is listing the hosts of those pages in the allowlist key, `allowedEgressHosts`.